Listing workflows, getting a workflow, getting its results and running it are the actions named by four tools in a plugin that can be added to Claude. The tool names are `list_workflows`, `get_workflow`, `get_workflow_results` and `run_workflow`, in that order. They belong to Orion by Gravity, the autonomous AI analyst plugin in the Claude marketplace.